**When is it worth switching all MCP tools off by default?**
*Listing tools one by one looks like extra upkeep.*

Two situations justify it in Claude Managed Agents (beta). One is an MCP (Model Context Protocol) server that exposes many tools when your agent needs only a few. The other is wanting tools that the server operator adds later to stay off until you review them. An `mcp_toolset` otherwise enables everything the server exposes. The pattern sets `default_config.enabled` to `false` and names the tools to enable:

```json
{
  "type": "mcp_toolset",
  "mcp_server_name": "github",
  "default_config": { "enabled": false },
  "configs": [{ "name": "list_issues", "enabled": true }]
}
```

After reviewing a new tool, add it to `configs` by name.